**How to Find, Vet and Maintain Community Skills with `legal-builder-hub`**

In Anthropic's Claude for Legal repository, a skill lives in a plugin's `skills/` folder and runs as a `/<plugin>:<skill>` slash command. The `legal-builder-hub` plugin handles skills written by the community, offering discovery and installation behind a trust gate.

1. **Install and set up the plugin in Claude Code.** After adding the marketplace and installing, restart Claude Code and run the interview. Like every plugin in the repository, this one ships a `CLAUDE.md` template practice profile that the cold-start interview fills in.

```bash
/plugin marketplace add <path-to-this-repo>
/plugin install legal-builder-hub@claude-for-legal
/legal-builder-hub:cold-start-interview
```

2. **Look for candidates.** Skill Registry Browser searches the registries you watch for community legal skills. Community Skill Recommender works from the other direction, suggesting skills based on your recent activity in other plugins.

```bash
/legal-builder-hub:registry-browser
/legal-builder-hub:related-skills-surfacer
```

3. **Evaluate a skill.** Skill QA measures it against the Legal Skill Design Framework.

```bash
/legal-builder-hub:skills-qa
```

4. **Install it.** Skill Installer adds a community skill with trust checks and skills-QA as part of the process.

```bash
/legal-builder-hub:skill-installer
```

5. **Keep it current.** Community Skill Updater checks for updates to the community skills already installed.

```bash
/legal-builder-hub:auto-updater
```

One more agent needs no slash command. Registry Sync is a scheduled agent that periodically checks the watched registries for new and updated skills. Scheduled agents belong in a plugin's `agents/` folder, which sits alongside `README.md`, `.claude-plugin/plugin.json` and, where a plugin has pre- and post-tool hooks, `hooks/`.